**`cloud` versus `self_hosted` in Claude Managed Agents**

`cloud` and `self_hosted` are the two environment kinds in Claude Managed Agents. With `cloud`, tools execute in a sandboxed container that Anthropic provisions for each session. With `self_hosted`, they execute on the developer's own worker. Three signals point to `self_hosted`:

- The tools have to run on the developer's infrastructure.
- Secrets are not allowed to leave that infrastructure.
- The job depends on binaries or data missing from the cloud container.

Without any of these signals, pick `cloud`.